`skills/claude-security/specs/patch-review-brief.md` is a file in the Claude Security plugin for Claude Code, which lives in the anthropics/claude-plugins-official repository on GitHub. It is the brief for the patch review, the step that examines a proposed fix for a security finding. The file opens by telling the reviewer, "Your dispatch names this file, and it is part of your dispatch." The dispatch is the assignment the reviewer receives, so the brief's contents count as part of that assignment.